`<CANNOT_REVIEW>` is an example of a sentinel, a marker string that Claude emits when it cannot proceed with a task. Registered as a stop sequence on a Claude API request, it becomes a content-aware early exit: generation ends when the model produces the string, so no output tokens go to explaining why the work could not be done. Two steps are needed. The string is registered as a stop sequence, and the prompt tells the model when to emit it:

```
If you cannot proceed with the review, output <CANNOT_REVIEW>.
```